**Q: I'm new to how Anthropic's claude-code-playground repo is organised. When Claude adds a new demo or skill there, where does it start and where does the result go?**

The repository's `CLAUDE.md` file, which gives Claude its working instructions for anthropics/claude-code-playground, sets three requirements for a new entry. First, the entry starts from the template at `_template/README.md`. Second, it must satisfy every item in `_template/PREFLIGHT.md`, so meeting most of them is not enough. Third, the entry gets a folder of its own, placed under the matching directory. The directory map in the repository's `README.md` shows which directory matches which kind of entry.